The Claude Financial Data Analyst is one of the starter projects in Anthropic's claude-quickstarts GitHub repository, where it lives in the `financial-data-analyst` folder. It is a Next.js application that joins Claude's capabilities with interactive data visualization. Users work with it through a chat interface, asking about financial data and getting analysis back. Like the other quickstarts, it is meant as a foundation that developers can build on and customize.